# Field guide: ten Claude models and where each can skip thinking

On the Messages API, a `thinking.type` value that the model accepts turns off thinking, so that the reply starts with no reasoning first. Availability depends on the model and on the platform. Two distinctions matter: Amazon Bedrock is separate from Amazon Bedrock (bedrock-runtime), and Microsoft Foundry (hosted on Azure) is separate from Microsoft Foundry (hosted on Anthropic).

**The wide group of platforms** is the Claude API, Amazon Bedrock (bedrock-runtime), Claude Platform on AWS, Claude Models on Google Cloud (Anthropic managed and Google managed) and Microsoft Foundry (hosted on Anthropic). All ten models below can turn off thinking there. The entries describe the two remaining platforms.

**Claude Opus 4.8, Claude Sonnet 5, Claude Haiku 4.5.** These models have the feature everywhere, including Amazon Bedrock and Microsoft Foundry (hosted on Azure).

**Claude Opus 5, Claude Haiku 5.5.** Both also have it on every supported platform, with a condition. They take `disabled`, and effort must be `high` or lower.

**Claude Sonnet 5.5.** Its reach and its effort ceiling are the same, but its value is `between_tools`. It does no up-front thinking, and progress updates still arrive as thinking blocks.

**Claude Opus 4.7.** Beyond the wide group, it can turn off thinking on Amazon Bedrock. It is not listed for the feature on Microsoft Foundry (hosted on Azure).

**Claude Opus 4.6, Claude Opus 4.5, Claude Sonnet 4.6.** These three have the feature on the wide group only. Neither Amazon Bedrock nor Microsoft Foundry (hosted on Azure) lists them for it.